**Publishing new revisions of an existing skill**

Each season a planetarium updates the skill that shapes its show narration. The release job was allowed `CreateSkill`, on the theory that a new revision is a creation, and the upload is refused.

Claude Platform on AWS maps version changes to the IAM action `UpdateSkill`, so that is what the job must be allowed:

| IAM action | Routes |
| --- | --- |
| `CreateSkill` | `POST /v1/skills` |
| `UpdateSkill` | `POST /v1/skills/{id}/versions`, `DELETE /v1/skills/{id}/versions/{version}` |
| `DeleteSkill` | `DELETE /v1/skills/{id}` |

Allowing `UpdateSkill` lets the job delete versions too. The mapping also matters for deny rules: denying `aws-external-anthropic:Create*` leaves version creation open, and denying `aws-external-anthropic:Delete*` leaves version deletion open. When the planetarium wants a role that can write nothing under `/v1/skills`, the policy denies all three actions, `CreateSkill`, `UpdateSkill` and `DeleteSkill`.